A tutoring agency owner remembers only part of a parent's surname and wants that record found. Later he wants something narrower: only the deals that meet a specific condition.

Anthropic's Small Business plugin covers both needs in the CRM field mapping of `crm-of-record.md`. In HubSpot, free-text search is `search_crm_objects`. In Zoho CRM it is `searchRecords`, with `executeCOQLQuery` for anything selective; every COQL query needs a `where` clause.

Salesforce takes three steps because it is reached through Headless 360's tools. The skill runs `discover` for "search records", runs `describe` on the operation it finds, and then runs that operation with `dispatch_readonly`. For anything selective it uses SOQL through the query operation, following the same three steps. On Zoho CRM, then, the surname lookup goes through `searchRecords` and the narrower deal question through `executeCOQLQuery`.